Seasonal instructors at a ski resort are told on their first day that Claude access is coming. The developer behind the resort's onboarding app drafted her own welcome email and a column where she ticks off who has signed up.

Claude Enterprise (claude.ai) already covers both jobs. Creating an invite through the Admin API, with `POST /v1/organizations/invites`, sends the invitation email. The invite then reports its own state, readable at `GET /v1/organizations/invites/{invite_id}`. It stays `pending` at first, becomes `accepted` when the recipient accepts, and becomes `expired` once its `expires_at` time passes. The server assigns `expires_at`.

Accepting an invite is one of two ways a person becomes a member. The other is the organization's single sign-on, where that is configured. Creating invites needs an Enterprise Admin API key with `write:members`, and reading them needs `read:members`.